To turn a PDF that already has fillable fields into a completed one, the pdf skill of the research-agent demo (repository anthropics/claude-agent-sdk-demos) sends Claude through a fixed sequence. First comes a JSON listing of the fields. Next come PNG renderings of the pages, which show the purpose of each field. The values to be entered then go into `field_values.json`, and a final script produces the output PDF. This sequence is written under the heading "Fillable fields" in the skill's FORMS.md.